Claude Models on Google Cloud (Google managed) sides with Amazon Bedrock on fallback credit headers, listing `fallback-credit-2026-07-01` or `fallback-credit-2026-06-01`. Claude Models on Google Cloud (Anthropic managed) sides with the Claude API and adds `server-side-fallback-2026-07-01` and `server-side-fallback-2026-06-01`, for four choices in total. Fallback credit is in beta on both offerings through the Messages API. It lets a hand-written retry on another model redeem a refusal's token, so that what the first model read from its cache is billed at the cache read price.